An agent that works with third-party services for many end users needs their tokens, and the application needs to know whose behalf each action was taken on. Handling this yourself would mean running a secret store and transmitting tokens on each call. Claude Managed Agents (beta) offers an alternative: register each credential once, then supply only an ID at session creation. The primitives that do this are called vaults and credentials.